# Worked example: a lost MCP call that may have created an issue

A developer asks Claude Code to file a bug through an HTTP MCP server named `tracker`. Claude calls the server's tool for creating issues, and this comes back where the result should be:

```text
MCP server "tracker" connection closed before the tool call was answered. The tool may have run: check whether it did before running it again.
```

Claude fixes most tool errors in Claude Code unaided, but this one needs a person. The connection dropped before the server replied, so Claude Code has no way to know whether the issue was created. The same message appears for calls to a claude.ai connector. Sending the call again without checking could leave two issues for one bug.

**Step 1: look in the service.** The developer opens the issue tracker and searches for the new issue.

**Step 2a: the issue is there.** The tool must not be run a second time. Claude saw only the error and never the result, so the developer tells it what happened: "The issue was created, so continue from there."

**Step 2b: the issue is missing.** The developer asks Claude to run the tool again. Reconnecting `tracker` beforehand is unnecessary, because Claude Code opens a new connection for the next call to any of that server's tools.

**If the developer also maintains the server.** A tool can be marked as safe to repeat, which allows Claude Code to repeat a call that was lost this way. The marking is meant only for tools that are safe to call twice. A tool whose second call would produce a second issue doesn't qualify.